A user who says "keep it under fifty dollars" before leaving has funded the timing experiments, and has not agreed to a more expensive Claude API application afterward. Permission for each task to cost more needs its own statement: either a named per-task figure or words to the effect of speed at any price. Without one of those, the cost limit per task defaults to no extra cost. `/claude-api latency-optimize` treats that limit and the measuring budget as separate things.